The value `"us"`, given to the `inference_geo` parameter of a `POST /v1/messages` call, confines model inference for that Claude Messages API request to US-based infrastructure. Only one other value exists: `"global"`, the default, under which inference may run in any available geography for optimal performance and availability. The parameter is supported on Claude 4.6 and later models, and earlier models answer it with a 400 error.